**Q: How does Claude rewrite product titles in the Small Business plugin's catalog refresh, and will they sound like my store?**

A: Before rewriting, Anthropic's `seo-ai-visibility` skill has Claude read the shared voice profile, because product copy carries the store's voice as much as email does. A rewritten title says what the product is and then gives the distinguishing detail, with brand, model, size and material included where they matter to a buyer. Bare SKUs and keyword stuffing are both treated as bad titles. The skill illustrates the difference with a furnace filter:

```
Bad:   HVAC-FLT-2025-B
Bad:   Best Premium High Quality Air Filter Furnace AC HVAC MERV 13 Cheap
Good:  MERV 13 Pleated Furnace Filter — 20x25x1, 6-Pack
```